Control plane and data plane are the two groups into which Claude API resources fall when choosing a tool. The first holds agents, environments, skills, vaults and files, and it suits the Anthropic CLI, `ant`. The second holds sessions and events, and it suits an Anthropic SDK. Neither tool is more capable than the other here: both reach the same API, and the split only says where a call lives.